Three months into an engagement, a contract lawyer is asked when it began and what prompted it. The matter-workspace skill in Anthropic's claude-for-legal product-legal plugin keeps that record in each matter's `history.md`, an append-only event log with the most recent entry at the top. The skill has Claude seed it when the matter is created:

```markdown
# History: [Client] — [short description]

Append-only event log. Most recent at top.

---

## [YYYY-MM-DD] — Matter opened

Intake completed. Slug: `[slug]`. Status: active.
[Any initial context worth preserving beyond matter.md — e.g., "Opened in response to inbound MSA draft from [counterparty]."]
```

The dated "Matter opened" entry notes that intake is completed, gives the slug (the matter's short name) and active status, and holds any starting context beyond `matter.md`, the summary file. Because newer entries go on top, the lawyer finds it at the bottom.